**Same task, three tools: install names and image locations for the MCP tunnel stack**

Helm, Argo CD and Docker Compose can each deploy the Claude Enterprise MCP tunnel stack, and they keep two settings in different places: the name of an additional install, and the location of images copied to a private registry. The table uses `mcp-tunnel-3` as the new install's name.

| Tool | What takes the name `mcp-tunnel-3` | What points at the private registry |
| --- | --- | --- |
| Helm | The release and the namespace; the certificates' Secret gets it too | `imagePullSecrets`, plus `repository` under `gateway.image` and `tunnel.client.image` |
| Argo CD | The Application and its namespace | The Helm values above |
| Docker Compose | The deployment directory that holds `docker-compose.yaml` | `PROXY_IMAGE` and `TUNNEL_CLIENT_IMAGE` in `.env` |

On Helm, the release name should still include `mcp-tunnel`. Without it, the Deployment, Secret and Job names start with `<release-name>-mcp-tunnel`, and Anthropic's documented commands fail to find them. Helm users also work in a fresh directory, which leaves the existing install's `values.yaml` and `rendered.yaml` intact.

The Helm image values follow a narrow rule. Your pull Secret is listed under `imagePullSecrets`, and `repository` is the only key to set under each image, which lets the chart's digests apply. The exception is an image that you built for a forward proxy by adding that proxy's CA; such an image needs `digest` set as well.

Argo CD follows the Helm instructions wherever no Argo CD instructions exist, which is why its registry settings match.

Docker Compose names a project after its directory, so the directory's name is what carries the new install's name.